The lead of a small mobile team has just onboarded her third engineer this month. Each time, she has sent the same chat message explaining which servers to hook up to the coding assistant, and she wants that setup to live with the code instead.

Claude Code 0.2.50 introduced a new MCP "project" scope for this. A scope is the level at which an MCP server is added to Claude Code, Anthropic's agentic coding tool for the terminal. With the new "project" scope, users could add MCP servers to `.mcp.json` files and commit those files to their repository.

This "project" scope was different from the earlier one with the same name. One release before, in 0.2.49, the previous "project" scope had been renamed "local".